**Q: I asked Claude how many files are in one of our SharePoint folders and the number was off when I checked by hand. Is the Microsoft 365 connector missing files or something?**

The wrong count comes from how the number was produced. With the Microsoft 365 connector in Claude Desktop (Claude for Government), a wrong file count for a OneDrive or SharePoint folder means Claude either estimated the figure or took it from a search, and search results can include files located outside that folder. Ask for a direct listing instead, with wording like: "Open the folder and list every file as a numbered list, without using search results." That request has Claude work from the folder's own contents rather than an estimate or a search.